**Created by** is a column on the Claude Console's Sessions page (`platform.claude.com/sessions`), and it tells you who started each Claude Managed Agents (beta) session. The list on that page covers every session in the workspace and also gives status, agent, token usage, cost and creation time. Selecting a session opens the session viewer, which only Developers and Admins can access.